The Helm setup and the Docker Compose setup are the two paths for a new MCP tunnel install in Claude Enterprise. The Helm path covers four tools: Helm, Argo CD, `kubectl apply`, and Kustomize. The Docker Compose path deploys on a Linux host. Choosing `kubectl apply` or Kustomize means you must also issue your own server certificate.